New Code sessions on Claude Sonnet 4.6 and Claude Opus 4.6 in third-party (3P) Claude Desktop deployments began opening in Auto mode on 2027-01-05, with v20.24353.0, as sessions on newer models do. A different mode selected by a setting or by the user still takes precedence. An organization that wants no Auto mode on any model has one key for it: `autoModeEnabled`, with the value `false`.